**Q: Claude keeps making tasks with vague one-word titles in Claude Code. Is there any point where I can step in as a task gets added?**

Yes, use the `TaskCreated` hook event. Hooks in Claude Code are handlers you define, such as shell commands, that run automatically at set points in a session. `TaskCreated` runs when a task is being created through the `TaskCreate` tool, so your handler sees the task at creation time.

The event suits three jobs: enforcing naming conventions, requiring that tasks come with a description, and preventing certain tasks from being created at all. For your vague titles, write a handler that checks the title against your convention and rejects the ones that fail.